A consultant returns to an agent sandbox he built with an older setup script and wonders whether he must start over. He had set up the `docker/` self-hosted sandbox demo from anthropics/claude-quickstarts with `agents/setup.sh`, and his `.env` has `CLAUDE_*_ID` lines. The same advice covers `docker-memory/`.

His environment and key keep working, because `start.sh` still honors `CLAUDE_ENVIRONMENT_ID`. The limit is that `ant apply`, the command that creates the demos' resources and records their IDs in `claude-lock.json`, can't adopt resources made the earlier way.

The runbook gives two options. He can keep using the existing resources and read the agent and store IDs from `.env` when he runs `ant beta:sessions create`. Or he can archive them in the Console, run `ant apply .` fresh, and then mint a key for the new environment.